Anthropic's Decagon case study reports that Decagon, a customer support software platform, reduced its over-inferencing rates by 70% with Claude. Decagon uses Claude to build AI agents that provide personalized, 24/7 customer service for enterprises. The 70% reduction appears twice in the case study: once as a headline figure at the top and again as the first item in the list of results that Decagon achieved with Claude.